**Forum thread: "Hard prompts end before the answer begins (Java SDK)"**

**Question.** My Java service calls the Claude Messages API with thinking enabled. Simple prompts work, but the hardest analysis prompts come back cut off. Should I give thinking a fixed budget so the answer has room?

**Accepted reply.** Thinking, the reasoning Claude does before answering, counts toward the `max_tokens` limit. A long stretch of it can consume the whole allowance before the first word of the answer. In Java you set that limit with `.maxTokens()`. The PHP name is `maxTokens`, and C# and Go use `MaxTokens`.

You have two direct fixes. Raise the limit, or lower effort, the setting that controls how readily and how deeply Claude thinks. Lower effort suits routine requests that cost too much or take too long, while higher effort is the cure for shallow answers, so for hard analysis consider the larger limit. A third route is Resumable Messages, currently in beta, which let Claude carry on with the same reasoning in another request.

The fixed budget you describe is extended thinking. That feature is deprecated and belongs to earlier models.

**Follow-up from the asker.** Part of this workload is moving to Claude Managed Agents. How do I configure thinking there?

**Reply.** You don't set a `thinking` field, because an agent has none. Managed Agents keeps thinking on at all times, and you tune it by setting effort on the agent's model. To see that it is happening, watch the session events for `agent.thinking`. That event reports thinking but contains no text.